**Questions about provenance and approvals in Claude Code tool telemetry**

*How can I tell whether a call used a built-in tool or an MCP server?*
Read `tool_source` on `claude_code.tool_decision`, the OpenTelemetry event that Claude Code logs for a tool permission decision. The attribute is never omitted and draws from a closed set: `"builtin"` for tools that belong to the CLI, `"mcp"` for MCP servers generally, and `"sdk_host_builtin_mcp"`.

*What does the third value cover?*
It covers a server that Claude Desktop provides in-process, in a session that Claude Desktop owns. Connectors and servers that a user added in the app are included.

*When does Claude Desktop own a session?*
Two conditions must hold. Claude Desktop started the session from one of its own entrypoints, `claude-desktop`, `claude-desktop-3p` or `local-agent`, and the session isn't a nested child.

*Why does one connector show two different values?*
Nested sessions label these servers `"mcp"`, and that includes sessions that Claude Code spawns itself. The owned session and its nested child can therefore describe one server differently.

*Does `tool_source` say who approved the call?*
No, that is the job of the separate `source` attribute. It reads `"hook"` if a `PreToolUse` or `PermissionRequest` hook returned the decision. At a prompt, a "Yes, and don't ask again" option yields `"user_permanent"` and saves an allow rule to the user's personal settings. A plain "Yes" for one call yields `"user_temporary"`, as does an option granting access for the rest of the session on a file edit or read prompt. Both of these user values are treated as accepts.